**Q: What evidence did Anthropic's Dolly case study point to for a teacher workload problem in the UK?**

Anthropic's Dolly case study cited the National Foundation for Education Research, which it reported as finding that workload pressures had pushed UK teacher supply to a critical state. The case study added that educators routinely carry home stacks of papers to grade, giving up evenings and weekends to administrative tasks. That workload problem is the backdrop for Dolly, a small education company whose platform uses Claude in Amazon Bedrock to help UK teachers save time on grading, lesson content and student progress reports.